**Writes to our EFS bucket are failing. Could I just move the workspaces to different storage while we repair it?**

Keep each workspace on the bucket. With customer-owned storage for Enterprise Frontier Safeguards (EFS, in beta), Anthropic retries a failed write to your bucket. Two deadlines apply, both counted from the request:

- **About 46 hours:** restore the bucket within this time, with each workspace still on it, or you can lose the data.
- **About 72 hours:** by this point Anthropic stops retrying, then deletes the data.

Nobody can recover deleted data, and it doesn't go to Anthropic-managed storage. Restore the bucket as soon as you can.